**My Python `async for` loop over `query()` just stops before all my messages are answered. No exception means it finished fine, right?**

Not necessarily. In the Python Agent SDK, if the async generator you passed to `query()` raises, the loop ends without any exception. The SDK logs this line at `ERROR` level, and Python prints it to stderr when you haven't configured logging:

```text
Prompt stream failed; closing stdin: <your exception's message>
```

For the traceback, wrap the generator's body in `try`/`except`, log the exception with its traceback, and raise it again:

```python
import logging

async def messages():
    try:
        yield build_message()  # your own code
    except Exception:
        logging.exception("Prompt generator failed")
        raise
```

Then fix whatever exception shows up in the log.